A support ticket lands with Colm, who administers Claude Desktop on a cloud provider at an engineering firm. A designer belongs to both the design group and the research group, yet her model picker shows only the design group's models. She expected to see everything from both.

The app is behaving as intended. In Claude Desktop on 3P, which is Claude Desktop on a third-party cloud provider, a user in several groups gets the model list from the highest-ranked of their policies that sets one. Lists from different policies aren't combined. Here both policies set a list and the design policy ranks higher, so its list is the one she receives. To give her a research model, Colm needs it to appear in the list of the policy that wins for her. These lists govern only the picker; hard limits are set at the provider.